# Decision guide: which way to get a plugin in Claude Desktop for Claude for Government

A plugin bundles capabilities such as skills, slash commands, sub-agents, and hooks. Since Claude for Government ships without a public plugin marketplace, the routes open to you depend on what your administrators add and permit. Each route starts at **Plugins** in the Claude Desktop sidebar.

**Your organization already offers what you need.** Administrators add the organization's plugins. Open the plugin and click **Add**.

**You have a plugin as a `.zip` file, or want a new one made.** This requires that administrators let you add your own plugins. Click **Add**, then install from the `.zip` file or have Claude build the plugin. The result exists only on the device where you added it. Anthropic does not control uploaded plugins, and Claude Desktop displays a notice reminding you to install only ones you trust.

**You may create skills but not add your own plugins.** Under that combination of permissions, the upload and create options under **Add** produce skills only, so they won't install a plugin package.

**The plugin lives in an outside catalog.** A plugin marketplace is a catalog of plugins from other sources. If administrators let you add marketplaces, select **Add > Add marketplace**. Permission alone doesn't settle the outcome: your agency's network and your administrators' settings determine whether the marketplace can be downloaded.